**Claude Tag and the Slack connector**

Claude Tag and the Slack connector are the two ways of using Claude with Slack. Claude Tag is configured once by an admin on behalf of the whole team, and it places Claude inside the Slack workspace. The Slack connector works from the other side: Claude stays in claude.ai and gains the ability to search the workspace's channels, direct messages, and files for context. Both are offered on Team and Enterprise plans, and the connector needs the Claude app in Slack to be installed first.